Narrowing usage or cost figures to Claude Science became possible in the Anthropic TypeScript SDK on 2026-12-18, when version 1.23.0 added that product to the product filter of the usage and cost reports. Claude Meetings had joined the filter earlier, on 2026-12-14, in version 1.21.0, the release that also brought chat and session tags to these reports.